**Q: I'm new to Summ and still need to get my wallets and exchanges hooked up. Does the Claude marketplace connector have anything for that side of things?**

It does. Summ turns history from exchanges, wallets and blockchains into crypto tax reports, and its connector for AI assistants lists six tools related to connecting sources and accounts:

```
connect_exchange
connect_wallet
find_integration
get_account_import_url
get_import_instructions
get_accounts
```

For your wallets and exchanges, the names to notice are `connect_wallet` and `connect_exchange`. The listing adds that you can ask the assistant to confirm an import has finished syncing before you rely on the numbers.